**Q: I run our district's Claude for Teachers account and can't find a HIPAA setting anywhere. Am I looking in the wrong menu?**

The setting isn't hidden; it doesn't exist for your organization type. HIPAA configuration isn't available for Claude for Teachers school and district organizations, so no HIPAA option shows up under Organization settings > Data and privacy. Student data in these organizations is handled under a different set of terms: the K-12 Terms of Service and the K-12 Data Processing Agreement, with FERPA-configured protections. The Help Center article "Claude for Teachers: your data and our terms" has more on how that arrangement works.